A Cowork reminder stays with its task on your computer. Reminders exist in Claude Desktop when an organization deploys it with its own model provider. An export of your work leaves them out, and they don't follow when your organization moves your work to its own server. Claude Desktop names the ones you asked for, either in a notice after the move or on the final screen of an import or export, so you can have Claude set them again.